Two customers of a wine-inventory startup want the same cellar assistant, which remembers each restaurant's reorder habits, but on different clouds. The developer, Yusuf, has one hard-coded string in his request code that switches on the beta feature, and he hopes it works everywhere.

That string has to depend on the platform. The assistant uses memory stores, the beta Claude Managed Agents feature that keeps information across sessions, and memory store requests need a specific beta header:

| Platform | Required header |
| --- | --- |
| Claude API | `agent-memory-2026-07-22` |
| Claude Platform on AWS | `agent-memory-2026-07-22` |
| Claude Models on Google Cloud (Anthropic managed) | `agent-memory-2026-07-22` |
| Amazon Bedrock | `managed-agents-2026-04-01` |

Sending both as a shortcut doesn't work. The three platforms that use `agent-memory-2026-07-22` return a 400 error for the pair on a memory store call, and that header shouldn't be sent on Amazon Bedrock.